Prompt caching on the Claude API does not require a Go developer to pick a block by hand. The cache marker can be placed automatically, and it then lands on the last block that can be cached. The Anthropic Go SDK provides this through a `CacheControl` field at the top level of `anthropic.MessageNewParams`. Explicit placement uses a field of the same name on an individual block, for example the last system text block.